# Architecture Memo: Porting a Per-Tenant Workspace Design from AWS to Google Cloud

**Current design.** Our multitenant service stores each tenant's custom Agent Skills (uploaded folders of instructions, scripts and resources) in a workspace of its own on Claude Platform on AWS. We chose this because the Skills API isolates custom Skills at the workspace and at no finer level. A custom Skill is not tied to an end user, a conversation or a session. Any API key with access to the workspace can read, use and delete every custom Skill in it, so Skills that must stay separate need their own workspace, reached only with keys scoped to that workspace.

**Why it works on AWS.** Workspace access there is controlled by cloud IAM, and an IAM policy can name an individual workspace to grant or deny access.

**What changes on Google Cloud.** Claude Models on Google Cloud (Anthropic managed) also puts workspace access under cloud IAM, but with a wider reach. An IAM role applies to all workspaces in the Google Cloud project. If we placed tenant A and tenant B in two workspaces of one project, that split would not limit who can read, use or manage the resources in either.

**Capacity.** The default allowance is up to 1,000 workspaces per organization. If the tenant count outgrows that, the route to more is our account team.

**Decision.** We will not copy the AWS layout into a single Google Cloud project and treat it as tenant separation. The port is on hold until we have reviewed the cloud platform access rules, a check that is needed on both platforms before workspaces are relied on to separate tenants.